Sending a user's selections back to Claude takes more than the selections alone. In the Claude Agent SDK (Python and TypeScript), the callback that handles an `AskUserQuestion` call must also return the array of questions it received, since the tool needs that array for processing. The selections are keyed by the full question text, with the picked option's `label` as the value. These two parts are the `questions` and `answers` fields of the updated input, shown here in Python:

```python
return PermissionResultAllow(
    updated_input={
        "questions": input_data.get("questions", []),
        "answers": {"How should I format the output?": "Summary"},
    }
)
```